**Decision Guide: Does a Task Suit the Ralph Loop Plugin?**

Ralph Loop, listed in the Claude plugin marketplace, implements the Ralph Wiggum technique: the same prompt goes to Claude over and over in a while-true loop until the task is done. The questions below compare a task with the kinds of work that the plugin's listing calls ideal for the technique.

**Is the project well defined, with clear success criteria?** The listing names such projects as an ideal fit. It also advises that, for best results, the prompt itself should contain explicit completion criteria and success metrics. If you can write down what "complete" means, put it in the prompt, because that text is what Claude receives on every pass.

**Is it greenfield work with automated verification?** Greenfield development means building something new, and the listing calls the technique ideal for it when automated verification is in place. This matches how the listing describes the loop: an autonomous improvement cycle in which Claude can refine its work based on test failures and earlier attempts.

**Can the work be improved in successive passes?** The broadest category in the listing is any task amenable to iterative refinement. The loop is described as self-referential, meaning that Claude reads its own past work and uses it to inform the next round of improvements.

A yes to any of these questions places the task in one of the categories that the listing names as ideal. The remaining preparation is the prompt, written with its completion criteria and success metrics stated outright.